**How to render a first video call with `@zoom/videosdk-react`**

These steps follow the React Hooks reference in the web Video SDK skill of the Zoom plugin, a partner-built Claude plugin in Anthropic's knowledge-work-plugins GitHub repository. The reference calls `@zoom/videosdk-react` the official React SDK, offering custom hooks and components for bringing the Zoom Video SDK into React apps.

1. Check the prerequisites. You need React 18+ and a Zoom Video SDK account with credentials.

2. Install the base SDK, then the React package, which comes as a tarball from a GitHub release:

```bash
npm install @zoom/videosdk
npm install https://github.com/zoom/videosdk-react/releases/download/v0.0.1/zoom-videosdk-react-0.0.1.tgz
```

3. Join a session and fetch the participant list. `useSession` takes the topic, a JWT token and a display name, and `useSessionUsers` supplies the people in the call.

4. Handle the states that `useSession` reports. `isLoading` is true while the join is in progress, `isError` is true when an error occurred, and `isInSession` is true while the user is in the session. All three are booleans. A fourth field, `error`, holds an Error object if there is one.

5. Render each participant with `VideoPlayerComponent`, passing the participant as `user`. Every one of these players must sit inside `VideoPlayerContainerComponent`, which is a required container.

```tsx
import { 
  useSession, 
  useSessionUsers, 
  VideoPlayerComponent, 
  VideoPlayerContainerComponent 
} from '@zoom/videosdk-react';

function VideoChat() {
  const { isInSession, isLoading, isError } = useSession(
    "session123", 
    "your_jwt_token", 
    "User Name"
  );
  
  const participants = useSessionUsers();
  
  if (isLoading) return <div>Joining session...</div>;
  if (isError) return <div>Error joining session</div>;
  
  return (
    <div>
      {isInSession && (
        <VideoPlayerContainerComponent>
          {participants.map(participant => (
            <VideoPlayerComponent 
              key={participant.userId} 
              user={participant} 
            />
          ))}
        </VideoPlayerContainerComponent>
      )}
    </div>
  );
}
```

The two early returns show a message during loading or after a failure, and the players appear only when `isInSession` is true.